A recipe app sends Claude a long block of cooking guidelines with every request. The developer edits one sentence near the top to mention the current season and notices that the stored work on the whole block stops being reused, even though nearly all of the text is the same as before.

This is how prompt caching in the Claude API behaves. The cache reuses an already processed prompt by prefix match: it compares the prompt from its beginning, so a change anywhere in the prefix invalidates everything after that change. The untouched guidelines below the edited sentence are lost along with it.

The fix is to design the prompt-building code around that rule. The developer leaves the fixed guidelines at the front, unchanged between requests, and places the seasonal sentence after them, where changing it cannot disturb the text that comes earlier.